Some options for a Claude API workload cannot be priced per task in advance, so a measured latency search lets them run briefly and reads the cost from the result. The brief run is the quick first pass of the model x effort x thinking sweep, which uses a subset of the eval's tasks, and the cost recorded there decides how the option is judged. The options treated this way are a larger model and a higher effort level, both of which count as paid levers (changes that cost extra).